Ravi has two chores this sprint. A new inventory endpoint has no tests, only a few sample requests and responses, and an older batch of tests written by a former colleague looks doubtful. Swagger Contract Testing, a Claude marketplace plugin, has a separate agent for each. The pact-generator agent generates new Pact consumer tests and provider state handlers, and it can start from existing code, OpenAPI specs or example request/response pairs, so Ravi's samples are a supported input. The pact-reviewer agent reviews Pact consumer tests and provider verification code, and it is meant for cases like auditing existing pact tests for best practice violations. Ravi would use pact-generator for the new endpoint and pact-reviewer for the inherited tests.